**Q: For a classifier built on Claude, accuracy is the only number I need to track, right?**

Accuracy is one of three. An evaluation answer in the Claude Cookbook "Retrieval augmented generation" guide (July 2, 2024) names three key metrics for evaluating a Claude-based classification system:

- **Accuracy** is the percentage of correct predictions.
- **Cost** is measured as the average cost per classification.
- **Speed** is measured as the 95th percentile response time.

The guide's judge model, Claude 3.5 Sonnet, treated accuracy, cost and speed as essential components, and it marked the generated answer correct because all three were present without contradictions. An evaluation that reports accuracy alone leaves out the cost and speed measurements.